**Q: I'm new to hooks. Is there one in Claude Code that runs when somebody types a slash command?**

There is: `UserPromptExpansion`. A hook is a handler, such as a shell command or HTTP endpoint, that Claude Code runs automatically at a point in its lifecycle. This event fires when a user-typed command expands into a prompt, before that prompt reaches Claude.

It has three typical jobs. You can block specific commands from being invoked directly, inject extra context when a particular skill is used, or log which commands users invoke. It fires for skills and custom commands as well as for MCP server prompts, and the matcher selects commands by name.